**What do you get from Rocket.new if the prompt is just one line?**

Anthropic's case study on Rocket, the Claude-based website generator, gives the example of a single sentence asking for a landing page for an indie electronic artist. The result, it says, is a complete site with animations, embedded audio tracks and a visual language matched to the genre, and very few follow-up prompts are needed. More complex requests produce multi-page websites with booking flows, forms and navigation. Rocket picks the fonts, color schemes and layout itself, using context that it infers from the prompt. CEO Vishal Virani said, "Even if a user puts in a one-liner, we're able to generate an intuitive result."